**Enterprise controls under the Claude ecosystem for legal**

The Claude ecosystem for legal, meaning Claude's connectors, plugins, partner MCP apps, and pre-built agent roles for legal work, runs entirely on the enterprise controls that regulated organizations require, according to Anthropic's guide "Claude for the legal industry." The controls that the guide names include SSO (single sign-on), SCIM (System for Cross-domain Identity Management), audit logs, custom data retention, and ISO/IEC 42001:2023 certification.